`dotnet new console` is the first step of the standard project setup for calling the Claude API from C#. Three steps follow it: `dotnet add package Anthropic`, editing `Program.cs`, and `dotnet run`. Together these steps supply the `.csproj` project file and the reference to the Anthropic package, which is the official Anthropic C# SDK. The Claude API call is written into `Program.cs` during the third step.

```bash
dotnet new console
dotnet add package Anthropic
# edit Program.cs
dotnet run
```